**Reading `anthropic-workspace-id`**

The `anthropic-workspace-id` header joined Claude API responses on August 11, 2026. It reports the workspace that the request's credential resolved to, whether that credential was an API key or an access token. The value is a workspace ID with the prefix `wrkspc_`. Requests that resolve to the organization's default workspace receive the header as well.